Marta runs a small agency that builds AI agents for clients, and each project asks for a different tone. She is tired of rewriting style instructions from scratch and wants ready-made writing styles that she can carry from one agent to the next.

A plugin called Writing Skills, listed in the Claude marketplace at claude.com/marketplace/plugins/writing-skills, is aimed at that need. According to its listing, it provides 16 production writing-style skills for AI agents. A writing-style skill here means a packaged way of writing, either a rule-based framework or a character voice.

The format matters for Marta's problem. The skills are delivered as SKILL.md files, which the listing describes as portable. To look at the plugin, she opens its marketplace page, where the set is described as 9 measurable frameworks and 7 character voices.